**Q: We built an internal plugin that only one team should get. How does the Claude API control who an org plugin is for?**

Through installation settings, which say which members an organization-owned Plugin is for. The beta Organization endpoints manage them with three calls:

```
GET    /v1/organizations/plugins/{plugin_id}/installation_settings
POST   /v1/organizations/plugins/{plugin_id}/installation_settings/{target}
DELETE /v1/organizations/plugins/{plugin_id}/installation_settings/{target}
```

`GET` lists the Plugin's installation settings, most recently created first. `POST` sets or changes a setting, and `DELETE` removes the Plugin's own setting. Both of those act either for the whole organization or for one RBAC (role-based access control) Group. If your team is an RBAC Group, you can set the Plugin's installation setting for that group.